Anyone writing a Claude Code mod to enforce an organization's policy has a published model to study. Mods are plugins whose handlers Claude Code calls in its own process, and one built-in mod guards what the organization manages from mods that users install. Its searchable name in `/plugin` is `cc-plugin-sec-default`. A user can't turn it off; an administrator sets the order in managed settings. The code is `sec-default` in the `mods` directory of the anthropics/claude-code repository: https://github.com/anthropics/claude-code/tree/main/mods/sec-default.